When a user asks "what's trending on X", or says "scan my X feed", "get X insights", "analyze tweets" or "scrape X", the task is to gather X (Twitter) content and draw insights from it. The X Content Intelligence plugin for Claude assigns this scraping and analysis to a dedicated skill, whose name is x-insights.